**I'm writing a Claude Code plugin, and its subagent depends on a hook and an MCP server. I was going to declare both in the agent's frontmatter. Will that work for people who install it?**

It won't. Claude Code ignores the `hooks` and `mcpServers` frontmatter fields, as well as `permissionMode`, when it loads an agent from a plugin, which is a security measure.

Declare them at the plugin level instead. Hooks go in the plugin's `hooks/hooks.json`, and MCP servers go in the plugin's `.mcp.json`.

Plan for the wider scope that comes with this. Hooks and MCP servers shipped in those two files apply whenever the plugin is enabled, rather than only inside the subagent, so design them knowing that they are active outside the subagent's runs too.